A freelance developer has taken over a client's web shop. The previous contractor left no notes on how to build the project, how its parts fit together, or which style rules the code follows. He has started a text file and is filling it in by hand as he discovers things.

Claude Code can write that overview for him. Its `/init` command scans the project and writes a file named `CLAUDE.md`, which summarizes three things: the build commands, the architecture and the conventions. No configuration is required beforehand. Working in the shop's repository, he enters:

```
> /init
```

When the scan is done, `CLAUDE.md` holds the summary he was trying to assemble. The command is meant for a first encounter with a repository like this one, and it works well followed by a request for a tour of the codebase.